# Questions and answers: budgeting Compliance API quota for a scheduled integration

**How fast can a job poll the Activity Feed?**
The Compliance API's shared limit is 600 requests per minute for each parent organization, or for the organization itself when it is a standalone Claude Console organization. Add up the traffic of every key, linked organization and concurrent worker, and keep the sum below that figure. Four workers that each send 200 requests a minute would exceed it together. Watching `anthropic-ratelimit-requests-remaining` lets a job slow down before a 429 arrives.

**Does a worker with a bad key use up the budget?**
Not if authentication fails. Requests with no key, an unrecognized key, or a Claude API key rather than a Compliance Access Key or Admin API key are turned away before the rate limiter.

**What about a valid key with the wrong scopes?**
Each such request spends one quota unit and then returns 403. A worker that loops on this error takes budget from the others, and retrying does not help: create a key that has the missing scope. The Security posture endpoint behaves differently, since it checks scope first and its scope 403 uses no quota.

**Are Security posture 404s free as well?**
No. That endpoint has its own lower limit in addition to the shared one, and a 404 counts against both when Security posture isn't available to the requested organization, when that organization's Security posture page has been turned off, or when the endpoint doesn't serve the organization. A job that queries such organizations spends quota on each call.

**What should a poller do if it still gets a 429?**
Wait the seconds given in `retry-after` and leave the pagination cursor unchanged, because the failed request returned no data.